**Questions and answers on securing a Zoom App's Express backend**

These answers come from the Zoom Apps security guide in the partner-built Zoom plugin (anthropics/knowledge-work-plugins).

**Why do sessions fail with no error?**
The app runs cross-origin inside Zoom's embedded browser, which withholds cookies from the app's server unless they are marked `SameSite=None`. That attribute requires `Secure` as well. The guide's `cookie-session` example sets both:

```javascript
app.use(require('cookie-session')({
  name: 'session',
  keys: [process.env.SESSION_SECRET],
  maxAge: 24 * 60 * 60 * 1000, // 24 hours
  sameSite: 'none',
  secure: true
}));
```

**Where are the OWASP security headers set?**
The guide sets four of them in a single `app.use` middleware that ends by calling `next()`:

```javascript
app.use((req, res, next) => {
  res.setHeader('Strict-Transport-Security', 'max-age=31536000');
  res.setHeader('X-Content-Type-Options', 'nosniff');
  res.setHeader('Content-Security-Policy',
    "frame-ancestors 'self' zoom.us *.zoom.us"
  );
  res.setHeader('Referrer-Policy', 'same-origin');
  next();
});
```

**What does PKCE add to OAuth?**
Proof Key for Code Exchange stops authorization code interception attacks. It is recommended for all Zoom Apps OAuth flows.

**How are the PKCE values produced?**
Node's `crypto` module generates a random verifier and hashes it into a challenge:

```javascript
const crypto = require('crypto');
const verifier = crypto.randomBytes(32).toString('hex');
const challenge = crypto.createHash('sha256')
  .update(verifier)
  .digest('base64url');
req.session.codeVerifier = verifier;
res.json({ codeChallenge: challenge, state: req.session.state });
```

**Which PKCE value may the frontend receive?**
Only the challenge goes out, either in a response like the one above or as part of the OAuth redirect URL. The guide stores the verifier in the server-side session, here as `req.session.codeVerifier`, and says the `code_verifier` never leaves the server.